**Questions and answers about using Datadog from Claude Code**

*Can Datadog data be queried without leaving Claude Code?*

Yes. A plugin called Datadog makes Datadog usable directly in Claude Code. It is in preview, according to its entry in the Claude plugin marketplace on claude.com.

*What can a user ask about?*

Dashboards, traces, metrics and logs are all named in the plugin's description. The exact sentence is "Query logs, metrics, traces, dashboards, and more through natural conversation." Because the sentence includes "and more", those four items do not mark the limit of what the plugin can query.

*In what form are the queries written?*

They take the form of natural conversation. Someone working in Claude Code who wants to look at Datadog logs or metrics asks about them conversationally.

*What sits between Claude Code and Datadog?*

The plugin works through a Datadog MCP (Model Context Protocol) server, and that server comes preconfigured.

*Where is the plugin listed, and what else does the entry show?*

Its page is https://claude.com/marketplace/plugins/datadog. Besides the description and the preview notice, the entry links to the plugin's source and displays a number of installs, which stood at 15,678.